A university lecturer learns that a student's essay tested positive for Claude's hidden text signal and is ready to conclude that Claude wrote it. The result doesn't support that conclusion by itself. A detected Claude mark, whether a watermark embedded in text or a Content Credential (C2PA) on a file, indicates only that the content may have been generated or processed by Claude. It does not confirm full provenance. People often use Claude to proofread, translate, summarize, or convert files, so output can carry a mark even when the ideas, text, or data came from another source. The student might have written the essay and had Claude proofread it. Marked content may also have been modified, excerpted, or combined with other material after Claude processed it.